List what an integration actually does with Claude's Compliance API before selecting its permissions. An eDiscovery tool that only reads chats and files has no use for deletion rights, so skip `delete:compliance_user_data`. An audit pipeline whose sole input is the Activity Feed needs one scope, `read:compliance_activities`. In both cases the rule is the same: give the Compliance Access Key the minimum scope set that covers the job.